A `user.define_outcome` kickoff stays in place when a Claude Managed Agents (beta) session or scheduled run delivers what it made. The event sets an outcome, a goal graded against a rubric, and it fits work that produces an artifact such as a report, a dataset or a PR. Emailing that artifact or posting it somewhere afterwards does not change the choice. Work that only changes records in outside systems, such as closing tickets, is the case that starts with `user.message` instead.